Placing inputs in the working directory ahead of sending the message, then reading results out of that directory later, is how file transfer works for one sandbox type in self-hosted Claude Managed Agents. No API serves the working directory, so you handle the files yourself, and the order matters: files first, message second. The sandbox type that uses this pattern is a worker that you start.